**Fullscreen mode in Claude Code is meant to stop flicker, yet I still see it under tmux. Why?**

Check your tmux version. Releases through the 3.6 series don't implement synchronized output, so Claude Code's fullscreen rendering (a research preview) may flicker more during redraws under those versions than it does when run directly in your terminal.

At startup, Claude Code probes the terminal to see whether it supports synchronized output, and it uses the capability whenever the terminal reports having it. If the flicker bothers you, there are two remedies: move to the newest tmux release, or give Claude Code its own terminal tab outside tmux.